Noticing every quirk early is easiest when the admins are in the room, so a Claude Tag deployment in Slack starts in one pilot channel they already use. During the first week they watch per-channel spend on the Usage page, check the Activity page for what's scheduled, or ask Claude Tag about its recent work. Once that is dull, one team with real work and its own channel instructions comes next, and finally everyone who asks. These three stages are the rollout rings, and they all sit under an organization ceiling that is set a single time.